The starting points by function in Anthropic's Claude Cowork deployment guide are suggested first use cases for Legal, Finance, Sales, Product, HR and Marketing. Each is described as a Level 1 entry point: a single, real deliverable that Claude produces against the team's actual files and systems. Anthropic chose them because they convert quickly into Level 2 skills, in which the workflow is encoded, once a team has run them a few times by hand.